**Image and PDF questions on the Claude API**

Image and PDF input on the Claude API lets an application ask Claude questions about a file. Given an image of a sales chart, Claude can name the month with the highest sales. Given a contract as a PDF, Claude can report the refund deadline. The file and the question about it travel together: the application sends the image or PDF in the same request as the question.